Wei is the only engineer at a small ticketing startup. The marketing team has asked her to hook their messaging platform up to the company's central data store and to the system where sales tracks its contacts. They also want the platform's code libraries placed in the company's apps.

The platform is Customer.io, and the Customer.io connector for Claude reaches beyond email work into this kind of setup. With the connector, Claude can set up integrations with a user's data warehouse, CRM (customer relationship management system), and other tools. It can also add the SDKs, or software development kits, to the user's apps. Wei connects Claude by signing in with OAuth and choosing accounts, workspaces, and permission scopes, then asks for the warehouse integration, the CRM integration, and the SDK additions.